Moving data out of source systems and into destination systems, whether on a schedule or when an event occurs, is the job of the pipelines that the Celigo platform calls flows. Building one raises questions of how to schedule it, how to chain it and how to manage errors. The Celigo plugin in the Claude marketplace addresses these topics, among others, in its building-flows skill.